A social worker knows exactly what software her field lacks, but she has never worked as a programmer. She asks whether anyone without that career has shipped and maintained a real product.

Justin Steele, co-founder of the nonprofit fundraising platform Kindora, is one such person. His background is in chemical engineering and philanthropy rather than software development. He had never built web applications before he started coding with AI tools a few years earlier.

Anthropic's case study says Claude Code closed that gap. It reported that since December, Steele had handled all of Kindora's development himself through Claude Code, shipping the product's full feature set based directly on what users ask for. He brought a chemical engineering degree and deep domain expertise in philanthropy to the work.